When a large share of a plant's reason codes simply read "Other", the coding has a coverage problem. The overnight production report is expected to call that out as a separate finding and not gloss over it. This instruction to Claude comes from `morning-plant-pulse`, the scheduled reporting chain in the Claude for Manufacturing plugin from Anthropic.